**Q: Which kinds of coding tasks does learning-output-style hand back to the user?**

Anthropic's learning-output-style plugin instructs Claude to ask you to write code in six areas:

- Business logic with multiple valid approaches
- Error handling strategies
- Algorithm implementation choices
- Data structure decisions
- User experience decisions
- Design patterns and architecture choices

These are decision points, places where your input matters to the result. A requested contribution under the plugin is meant to be 5-10 lines of meaningful code, and Claude is told to prepare the context and location and to explain the trade-offs involved.